To avoid 429 rate-limit errors from DeBank, a 0.3-second pause goes between one wallet's request and the next. This spacing applies when Claude Code fetches DeBank data for each EVM wallet in order to compare it with the balances recorded in TRES Finance. The rule is written into tres-asset-balance-validation, a skill of the TRES Finance plugin.